**Interview question with a model answer: where can a Claude Managed Agents agent's tools run?**

*Question.* "Describe the hosting arrangements for Claude Managed Agents and what a team operates in each."

*Model answer.* There are three arrangements.

With a cloud sandbox, a session's tools and code execute in an isolated Linux container on infrastructure that Anthropic manages. The agent toolset is what the agent uses in its sandbox. It consists of eight built-in tools: bash, read, write, edit, glob, grep, web fetch and web search.

With a self-hosted sandbox, the agent's tool calls move to the team's infrastructure, and Claude continues to run on Anthropic's side. A worker claims sessions from the self-hosted environment and runs their tool calls. The team can use a prebuilt one, available in the `ant` CLI and in the Python, TypeScript and Go SDKs.

With Self-hosted Claude Managed Agents, the team hosts the entire service. That means four things: the API, the agent loop, the storage and the sandboxes.

*Follow-up.* "Does the agent lose its cross-session memory in a self-hosted sandbox?"

*Model answer.* No. That memory is kept in memory stores, which are sets of text documents that the agent reads and writes so that information persists between sessions. In a self-hosted sandbox, the team's worker downloads the memory store into the sandbox and syncs it back to the store.

*What the interviewer listens for.* A strong candidate keeps the two self-hosting options apart, since one relocates only tool execution and the other relocates the whole service. The candidate also names Go alongside Python and TypeScript as an SDK with a prebuilt worker.